Watching an agent work on a self-hosted Claude Managed Agents server is possible from a browser or from a shell. In the browser, the server's console has a **Sessions** list, though only administrators see the sessions that were started with the server API key. In a shell where `ANTHROPIC_BASE_URL` and `ANTHROPIC_API_KEY` point at the server and `SESSION_ID` holds the session's ID, one command does the job:

```bash
ant beta:sessions connect "$SESSION_ID"
```

That subcommand, `ant beta:sessions connect`, takes the ID that starts with `sesn_`.